Five and a half minutes pass, and the terminal of an engineer at a parking-payments app reports a timeout. She was shutting down the old link between Claude and the garage-occupancy service, an MCP tunnel in Claude Enterprise marked "This is a beta tunnel". The Helm release is still installed, because `&&` runs the uninstall only after a successful wait:

```bash
kubectl -n mcp-tunnel scale deployment/mcp-tunnel --replicas=0
kubectl -n mcp-tunnel wait --for=delete pod --timeout=330s \
  -l app.kubernetes.io/instance=mcp-tunnel,app.kubernetes.io/component=gateway &&
  helm uninstall mcp-tunnel -n mcp-tunnel
```

Rerunning them immediately skips a check. When the 330-second wait times out, look for a stuck pod first:

```bash
kubectl -n mcp-tunnel get pods
```

After that check, she runs the stop commands again, still with the old install's own name (`mcp-tunnel` by default) and never the replacement's name, `mcp-tunnel-3`.